# Worked example: who used one chat project on a given day

An administrator at a Claude Enterprise organization wants to see, member by member, how a single chat project was used on 2026-05-04. The Claude API endpoint for this is Get Chat Project Usage, `GET /v1/organizations/analytics/apps/chat/projects`, which returns activity metrics per project for a day, sorted by project ID, with cursor-based pagination. The key in `$ANTHROPIC_API_KEY` has the required `read:analytics` scope. The `anthropic-version` header is optional, so it is left off here.

`$PROJECT_ID` holds the tagged project id, which looks like `claude_proj_...`.

```bash
curl -G https://api.anthropic.com/v1/organizations/analytics/apps/chat/projects \
    -H "Authorization: Bearer $ANTHROPIC_API_KEY" \
    -d date=2026-05-04 \
    --data-urlencode "filter[]=project_id:$PROJECT_ID" \
    --data-urlencode "group_by[]=user_id" \
    -d limit=200
```

Because of `group_by[]=user_id`, the project is broken out per member and each row carries `user_id` as an additional field. The other supported grouping is `rbac_group_id`. Any different dimension returns 400, and `group_by[]` holds at most 100 entries.

Without `limit` a page would hold 100 results; the parameter ranges from 1 to 1000. Grouped rows paginate like ungrouped ones. If `next_page` holds a cursor, the administrator repeats the call with one more line and stops once `next_page` is null:

```bash
    --data-urlencode "page=$NEXT_PAGE"
```

To follow up on one person, the administrator adds a `user_id` filter with a tagged id (`user_...`) taken from the response. To limit the view to an RBAC group, an `rbac_group_id` filter accepts either a bare group UUID or the tagged `rbac_group_...` id that responses and the spend-limits API emit. That filter matches anyone who held the group at any point during the covered UTC day, which is called time-of-usage attribution.